**Q: Spring Boot auto-creates my MCP client. Is there a hook for customizing it in code?**

Yes. The Spring AI client for the Model Context Protocol (MCP) supports customization through `McpClientCustomizer` beans in Java. The bean comes in two forms, which differ in their type parameter:

* `McpClientCustomizer<McpClient.SyncSpec>`
* `McpClientCustomizer<McpClient.AsyncSpec>`

The first takes the sync client spec and the second takes the async one. The Brave Search chatbot example sets `type: SYNC` under `spring.ai.mcp.client`, so the `McpClient.SyncSpec` form matches it. These beans are an additional option on top of properties such as `name`, `version` and `request-timeout`.